**Swap points in the latency multi-agent notebook**

`TASK_TOOLS`, `make_task_handlers`, the two system prompts (`LEAD_SYSTEM` and `HELPER_SYSTEM`) and the question are what you replace when adapting the Claude Cookbook's Python notebook "Multi-agent teams under latency pressure and budgets" to your own task. Keep the time mechanism as it is: `TeamClock`, `clock_line`, `stamp_elapsed` and `TIME_MATTERS`. The lead agent's run shows where several swap points plug in:

```python
task_handlers = make_task_handlers(hub)

answer = await run_agent(
    hub,
    clock,
    "lead",
    system=LEAD_SYSTEM,
    task=question + time_matters,
    tools=[*TASK_TOOLS, CREATE_SUBAGENTS, SEND_MESSAGE, WAIT_FOR_MESSAGE],
    dispatch={**task_handlers, "create_subagents": create_subagents},
    show_clock=show_clock,
)
```